Three kinds of job share one agent at a recipe-publishing site. Draft recipes should get the newest agent configuration, the printed cookbook needs a fixed one, and a holiday special needs a one-off tweak.

Claude Managed Agents (beta, header `anthropic-beta: managed-agents-2026-04-01`) handles all three through the `agent` field of the CreateSession request, which starts a session (a run of a stored agent). The field accepts three forms:

- A string ID such as `"agent_abc123"`, which is shorthand for the latest version.
- An object `{type: "agent", id, version}`, which names a specific version.
- An object `{type: "agent_with_overrides", id, version?, ...}`, which applies changes to that session only.

The cookbook job would send the second form:

```json
{
  "agent": { "type": "agent", "id": "agent_abc123", "version": 4 },
  "environment_id": "env_abc123"
}
```

In Python and TypeScript, the method is `client.beta.sessions.create`, and the SDK adds the beta header itself.